**The `type` field on Compliance API project attachments**

`type` is the discriminator on every entry that List project attachments returns in the Claude Compliance API, which is available to Claude Enterprise organizations. It takes one of two values. `project_file` marks a file upload, and `project_doc` marks a plain-text document. The two shapes have separate content endpoints: Download file content serves the first, and Get project document content serves the second. Code that walks the attachment list must branch on `type` and call the matching endpoint for each entry.